Capability uplift skills and encoded preference skills, Anthropic's two general kinds of Agent Skills, may need testing for different reasons. The first kind, which helps Claude with things the base model can't do reliably, may become less necessary as models improve, and evals reveal when that has happened. The second kind, which sequences work according to a team's process, is more durable. Anthropic says it is only as valuable as its fidelity to the actual workflow, and evals verify that fidelity.